# Reading a Claude Security finding, field by field

A finding is the record that Claude Security (in beta for Enterprise plan users) creates for a vulnerability. By the time a reviewer sees it, the finding has been through multi-stage verification, in which Claude critically reviewed its own results in order to cut false positives and noise. The fields let the reviewer check the reasoning.

## Fields that identify and track the issue

- **Title:** a short descriptive name.
- **Severity:** Critical, High, Medium, or Low.
- **Category:** the finding type, with its CWE ID when one applies.
- **Location:** file path and line range, linked to the source.
- **Status:** Open or Resolved, along with the date found.
- **Assignee:** the assigned person, if any.
- **History:** all changes to the finding, newest first.

## Fields that explain the issue

- **What Claude found** describes the problem and why it matters. It can include a diagram of the attack path.
- **How to fix** gives guidance on resolving it.
- **Evidence** lists the files and line ranges that Claude cites, grouped by repository, together with the branch and commit that were scanned.
- **How the attack works** shows how an attacker would reach the issue and exploit it.
- **Why Claude believes it** is Claude's assessment of the exploit scenario, its preconditions, and its impact.

## Findings that span repositories

Location can cite several files and several repositories. Claude Security follows data flows between files and between the repositories in a project, and this understanding of how the code fits together lets it catch multi-component vulnerabilities and bugs that traditional rules-based scanners cannot detect.